**Q: I'm new to the Claude for Manufacturing plugin and we never recorded what our plant can make, things like materials, machines and tolerances. What happens if a quote request comes in anyway?**

That record is called the capability profile, and the `onboarding` skill captures it. When it is missing, the `customer-inquiry-intake` skill in Claude for Manufacturing tells Claude that the bid/no-bid recommendation is "constraint-free and must say so." Manufacturability, meaning whether the plant can build the part as specified, cannot be checked against a profile that doesn't exist. The disclosure matters because an unqualified "bid" that never ran the check reads exactly like one that passed it. With the statement attached, your estimator knows the request was never compared with the plant's materials, processes, size envelope, tolerances or certifications.